Three months after a connector went in, a newly hired engineer asks why the plant reads its data through a database view instead of an API. With the custom-connector skill from Anthropic's Claude for Manufacturing plugin, the answer is in the tier decision record. The skill chooses one rung of a seven-tier access ladder, and the record states which rung, why, what was ruled out, and what the customer gives up by not being one rung higher. It lives in the connection plan, `connector-output/connection-plan.html`, with each rung and the call that checked it. The chat reply leads with the recommendation, the status, three questions and a manual/export/API comparison, and it names that file. The skill says the decision record matters more than the code, because the next engineer reads it.